# What the back end must present to receive an ID token from Claude

An authorization code does not travel alone in Sign in with Claude, a Beta Service whose behavior can change. In Step 3, the back end sends `auth.claude.com` the code together with a code verifier and, for some apps, a client credential. The reply is the ID token.

**The code verifier** belongs to Proof Key for Code Exchange (PKCE), which is required and must use `S256`. At the start of a sign-in, the back end makes a random verifier and hashes it into a code challenge. In Python:

```python
import secrets

from authlib.oauth2.rfc7636 import create_s256_code_challenge

code_verifier = secrets.token_urlsafe(64)
code_challenge = create_s256_code_challenge(code_verifier)
```

The authorization URL carries `code_challenge` and `code_challenge_method=S256`, beside `response_type=code`, `client_id`, `redirect_uri`, `scope`, `state`, and `nonce`. The verifier is absent from those eight parameters and is sent only in Step 3.

**The client credential** takes one of three forms:

- A client assertion is a short-lived JSON Web Token (JWT) from the app's identity provider. It is sent as `client_assertion`, with `client_assertion_type` set to `urn:ietf:params:oauth:client-assertion-type:jwt-bearer`. Its `aud` claim has to be the **Expected audience** shown on the app's **Client authentication** tab.
- A client secret is sent as `client_secret`, replacing both assertion fields.
- A public client has no assertion. It leaves out both fields and needs no function to read an assertion file.

Receiving the ID token does not finish the sign-in. Step 4 validates it, including a check of the `nonce` stored at the start, and only afterward does Step 5 create or link the user's account.